An e-learning provider's developer builds a to-do list of security items that still need a person's sign-off in Claude Enterprise. Administrators complain that some listed items offer no way to sign off at all.

The list takes every entry rated `not_attested` from the Compliance API Security posture endpoint (`GET /v1/compliance/organizations/{organization_id}/security_posture`). That rating includes entries whose `status` is `attestation_not_enabled`, meaning that nobody can attest to the control. The Security posture page shows those as Descriptive and does not count them, so the list should drop them.

The opposite problem sits in the `descriptive` rating, which can hide a control that could not be read. Those entries have `status` `not_evaluated` and deserve their own list.

```python
def split(controls):
    todo = [c for c in controls
            if c["rating"] == "not_attested"
            and c["status"] != "attestation_not_enabled"]
    unread = [c for c in controls if c["status"] == "not_evaluated"]
    return todo, unread
```